Who operates PgBouncer decides how self-hosted Claude Managed Agents servers get reconnected after its mode changes from transaction to session. When you run it, a full stop with `SHUTDOWN` followed by a start does the job. A reload, or a provider-managed PgBouncer, requires restarting the servers immediately after the change:

```bash
# Docker Compose, from the directory of the running stack
# (the service is cma-onprem on 0.15.0 or earlier)
docker compose restart cma-server

# Kubernetes
kubectl -n cma-server rollout restart deployment -l anthropic.com/role=server
```